A cache miss right after retrying a rate-limited Claude request without `speed: "fast"` is expected behavior. The retry runs at standard speed, while the earlier fast mode traffic cached its prefix at fast speed, and prefixes are not shared between requests at different speeds. Applications that use prompt caching should count this miss as a consequence of falling back from fast mode to standard speed.